**Advice column: "My coworker couldn't follow my Claude prompt"**

*I wrote a prompt asking Claude Sonnet 4.6 to prepare our weekly inventory summary. A coworker from another team read it and asked five questions before she could start. Does that matter, since the model is the real reader? — Puzzled in Operations*

It matters, and you ran the key test by accident. Anthropic suggests showing a prompt to a colleague with minimal context on the task and asking that person to follow it. If the colleague would be confused, Claude will be too. Picture Claude as a brilliant but new employee: the ability is there, but knowledge of your norms and workflows is not. The more precisely you explain what you want, the better the result.

Turn her five questions into text in the prompt. State the output you want, along with its format and constraints. If you hope for more than the task strictly requires, such as a note on low-stock items, request it explicitly. Don't rely on Claude to infer it from a vague line. Where order or completeness matters, write sequential steps as a numbered list or bullet points:

```text
Prepare the weekly inventory summary.
1. Total the units on hand for each warehouse.
2. List every item with fewer than 20 units.
3. Present both results as tables, then add a two-sentence overview.
```

This advice, being clear and direct, is a general principle. It belongs to the general techniques part of Anthropic's prompt engineering reference, which covers current Claude models, including Claude 4.6 and later models and Claude Haiku 4.5. The reference has two other parts: model-specific guidance, for where a single model behaves differently and what to change in your prompt, and migration considerations, for prompts written for earlier generations.